Someone who wants Claude to test an approach, inspect the result and repair mistakes before showing anything is asking for more thinking time, more tool calls and more verification. A person who wants a fast, direct response is asking for shorter thinking and less checking. Both preferences are expressed through one control in Claude Chat and Cowork: raising effort produces the first behavior, and lowering effort produces the second.